An opaque AADSTS700016 at sign-in is what the Claude Office add-in produces when a non-global `graph_cloud` value has no `graph_client_id` beside it. Word, Excel and PowerPoint share the auth path, and `graph_cloud` sets their Entra SSO authority as well, so an administrator who sets it should also put it in the `office` manifest. The missing pairing and any unrecognized value (a hard error) are checked by the add-in at load and, under identical rules, by the claude-for-msft-365-install plugin's `build-manifest.mjs`.